Did a publish create a Claude artifact or update one that already existed? In the Compliance API activity feed at GET `/v1/compliance/activities`, the optional boolean `is_redeploy` answers that: false for a creation, true for an update. The version made live by the publish appears in the optional `claude_artifact_version_id`, the kind of artifact (code, html, react and so on) in `artifact_type`, and the published artifact's identifier in `claude_published_artifact_id`. All four fields belong to the `claude_artifact_published` activity.